# Code review: a history filter that throws away Claude's thinking

**Context.** A Python chat app calls Claude Opus 5.6 through the Claude API and keeps each conversation in a list that it resends with every new message. The change under review trims Claude's reply before saving it:

```python
to_save = [block for block in response.content if block.type == "text"]
```

The author's note reads: "The other blocks are blank, so there is nothing to keep."

**Review comment: please don't merge this as written.**

A reply from the Claude API arrives in pieces called blocks, and it can include more than the answer that people read. Two kinds are common. Text blocks contain the answer. Thinking blocks contain the thinking Claude did before the answer. The line above discards the second kind.

Those blocks are not actually blank. With Claude Opus 5.6, thinking blocks look empty by default, yet they still hold the full thinking in encrypted form. Judging them by appearance loses real content.

The loss matters on the next turn. When the app sends thinking blocks back with the next message, Claude can build on that thinking. For this reason the history should hold every block exactly as Claude sent it, including the ones that look empty.

**Requested change.** Save the reply without filtering:

```python
to_save = response.content
```

Since `response.content` is Claude's whole reply, storing it in the conversation history stores every block. The `block.type == "text"` check is appropriate where the app decides what to show people, and it should stay out of the code that saves the history.